**Q: Does Claude Code stop once the code is written, or can it help get things shipped?**

Claude Code carries on past implementation. Two of the five software lifecycle stages that this coding agent supports deal with building and shipping.

In the Build stage, Claude Code helps you implement code, write tests and execute them, and create commits and pull requests (PRs).

In the Deploy stage, it helps you automate CI/CD, configure environments, and manage deployments.

You could therefore have it implement a feature, run the tests, and create the PR, then turn to it again for CI/CD automation or environment configuration. When it runs commands, Claude Code asks for confirmation before any potentially destructive action.